**Why interactive coding sessions cost more tokens on Claude Opus 4.8**

Coding agents come in two broad shapes. An autonomous, asynchronous agent receives a single user turn and works through the task alone. An interactive, synchronous agent trades many turns with a person as the work proceeds. Claude Opus 4.8 can differ in both behavior and token usage between these shapes, and it tends to spend more tokens in the interactive one.

The main cause is that Claude Opus 4.8 reasons more after user turns. That reasoning has value: in long interactive coding sessions it can improve long-horizon coherence, instruction following, and coding capability. It also raises token usage.

Three product choices help maximize performance and token efficiency together. The first is to set the effort parameter, which trades capability against speed and cost, to `xhigh` or `high`. The second is to add autonomous features such as an auto mode. The third is to cut the number of human interactions that the product requires from its users.

Fewer interactions put more weight on the opening message. The first human turn should state the task, the intent behind it, and the relevant constraints. A clear, accurate, well-specified description helps maximize autonomy and intelligence while keeping down the extra tokens spent after user turns. This pattern suits Claude Opus 4.8 because it is more autonomous than prior models. The opposite pattern, an ambiguous or underspecified request revealed a piece at a time over several turns, tends to lower token efficiency by comparison and sometimes lowers performance too.